**Q: Users of my chat app stare at a blank panel while Claude reasons. Is there anything I can put on screen before the reply is ready?**

There is. With thinking on the Claude API, where Claude reasons through a problem before answering, your app can stream a summary of that thinking. Display the summary as it arrives, then display the answer that follows it.

Build the interface so that it copes with having nothing to show. In a tool loop, Claude determines the need for thinking again on each request, so a `thinking` block can be missing from any of them. A request that only processes tool results can skip thinking even at `xhigh` or `max` effort. With the `"disabled"` thinking type, there is no thinking to summarize at all.